Pre-use testing of a Keycloak realm means running the tests for accepting grants, the operator's tests included, before the realm serves a self-hosted Claude Managed Agents deployment. Two of those tests take a Keycloak-specific form. For the operator's scope test, the added scope is `roles`, and the result must be `invalid_scope`. For the test with another audience, the realm test that changes the MCP server's URL in every scope's mapper provides the coverage.